**Gateway allowlist: keep `authorization` and `retry-after`?**

*Header allowlist on our gateway. Traffic is OpenAI SDK to Claude API. Keep those two or drop them?*

Keep both. Anthropic's OpenAI SDK compatibility layer fully supports `authorization` and `retry-after`. What changes is the credential: replace your OpenAI key with a Developer API key from the Claude Console, as in this Python client.

```python
import os
from openai import OpenAI

client = OpenAI(
    api_key=os.environ.get("ANTHROPIC_API_KEY"),
    base_url="https://api.anthropic.com/v1/",
)
```

One addition may be needed on the allowlist. If the key is a personal or service account key scoped to the organization, every request must also carry the `anthropic-workspace-id` header, which you can set as a default header on the client.